Reviewing a colleague's draft settings for a hotel group's rollout, Nadia finds both a shared key and the IDs for personal Microsoft logins, added "just in case". She wants the rule for what the configuration should contain.

Using Microsoft Foundry through configuration keys in Claude Desktop on 3P comes down to three things. Set `inferenceProvider` to `foundry`. Supply the resource name in `inferenceFoundryResource`, from which the app constructs the endpoint `<resource-name>.services.ai.azure.com`. Provide exactly one credential source.

The credential sources to choose from are:

- an API key in `inferenceFoundryApiKey`
- in-app Entra ID sign-in, using `inferenceFoundryTenantId` and `inferenceFoundryClientId`
- a credential helper in `inferenceCredentialHelper`, an executable that prints the credential to stdout at runtime

Since the hotel group wants per-user identity, Nadia keeps the Entra ID values and removes the API key. The resource name remains required even when requests go through a gateway.